**Finding an old prompt from any project in Claude Code's classic renderer**

A prompt written in some other project can be found in Claude Code's classic renderer through the inline reverse history search, whose scope always covers every project. Open it with `Ctrl+R` and enter part of the text you remember; the prompt input shows whichever entry currently matches. If that entry isn't the one you want, hit `Ctrl+R` again to move to older matches. Fullscreen rendering uses a search dialog instead.